**Why two project IDs roll up under `CC-4410`**

Usage from a `chan_` ID and usage from a `claude_proj_` ID can land under one value, say `CC-4410`, in a report grouped with `group_by[]=tags.claude_project[cost_code]`. In the beta Usage and Cost Analytics API on Claude Platform (header `analytics-usage-cost-2026-08-24`), this is expected after a classic project, which bundles chats, is upgraded and its tags are copied to the new project. The shared value holds until someone changes a tag on either ID, and it depends on the upgrade having copied the tags.